The `wrap-up` skill in anthropics/launch-your-agent is described as idempotent, meaning that running it again just refreshes the overview page and tables. Its role is limited to reporting on a Claude Managed Agent build and suggesting upgrades. Claude is told not to re-litigate design decisions during the wrap-up; any changes go through `/launch-your-agent`, or a plain conversation, afterwards.